The Gmail fallback is a rule in the business-pulse skill of Anthropic's Small Business plugin that covers a failed Gmail call, since Gmail authentication can be flaky. When the call errors, the skill tells Claude to skip the Watch List (the part of the report drawn from mail threads) silently and to add "Gmail unavailable" to the appendix. The error itself is not to be surfaced in the body of the pulse, which is the report the skill produces.